**`setup renew-cert` works entirely inside the cluster**

`setup renew-cert` is the command that the cert-renew CronJob runs in Anthropic's Helm chart for MCP tunnels, a Claude Platform research preview, when programmatic access is in use. It signs a fresh server certificate with the certificate authority (CA) already stored in the Kubernetes Secret. The job calls no APIs, and the only permissions it requires are the Kubernetes RBAC that the chart grants. Because the proxy hot-reloads the certificate from the Secret mount, the Deployment does not have to be restarted.